**Handing off manual, repetitive processes**

Repetitive work that people do by hand can be converted into workflows and agents, according to a partner listing on the Claude Marketplace. Once converted, the listing says, a process runs on a schedule and behaves the same way on each run. The capability appears under the heading "Hand off repetitive work", and it belongs to Major, a governed platform whose builder and agents are powered by Claude.